**The base URL for Claude Tag domain requests**

`https://api.anthropic.com/v1/organizations/claude_tag/bundles/{bundle_id}` is the prefix of every URL that manages a Claude Tag Bundle's domain entries, the allow and block entries that select requests. Each call carries an Enterprise Admin API key along with the Claude Tag API headers. The API is a beta with the header value `experimental-claude-tag-2026-10-21`, and no organization outside Claude Enterprise can use it.

```http
GET https://api.anthropic.com/v1/organizations/claude_tag/bundles/{bundle_id}/domains
```